`cache_control` is the field that turns on prompt caching in Claude's Messages API, where the feature is opt-in. It can go at the top level of the request, which is called automatic caching, or on individual content blocks, which are called explicit cache breakpoints. This Python SDK example uses the top-level form:

```python
client = anthropic.Anthropic()

response = client.messages.create(
    model="claude-opus-5-6",
    max_tokens=1024,
    cache_control={"type": "ephemeral"},
    messages=[
        {
            "role": "user",
            "content": "Analyze the major themes in 'Pride and Prejudice'.",
        }
    ],
)
```